**We'd like our model calls to say which session and agent they came from. Do I keep the attribution option from self-hosted Claude Managed Agents 0.15.0 when we upgrade?**

Delete it. Releases after 0.15.0 include the session, agent, and environment IDs in every model call to the Claude API, so those calls carry the identifiers without the old setting.

Leaving the setting in place does harm: your server doesn't start if it's still there. It can appear under two names, so search for both before the maintenance window:

- `inference.attribution`
- `CMA_INFERENCE__ATTRIBUTION`

Remove whichever one you find from the settings that you copy to the new release. The same advice holds for upgrades from any release earlier than 0.15.0.